**I'm an Owner of our Enterprise organization. If a Claude Science chat gets paused by safeguards and a researcher sends feedback, where does it go, and can I switch that off?**

It goes to Anthropic. When Claude's safeguards pause a chat in the Claude Science desktop app and a member sends safety feedback, the submission includes a copy of that conversation, and Anthropic uses it for future improvements to its safety systems. To stop your researchers from providing feedback, an Owner of a Team or Enterprise organization can turn off the **Rate chats** toggle under **Organization settings** > **Data and privacy**. The standalone app itself has closed, with Enterprise access ending on January 8, 2027 (December 16, 2026 for other plans), and Claude Science is now in Claude.